Live events can arrive while a reconnecting client is still reading a Claude Managed Agents session's history, so something has to hold them. An open event stream does that by buffering, which is why the order in Java is open, list, iterate. The method that opens it is `client.beta().sessions().events().streamStreaming(session.id())`, placed in try-with-resources ahead of the history call:

```java
try (var stream = client.beta().sessions().events().streamStreaming(session.id())) {
    // open and buffering
    for (var past : client.beta().sessions().events().list(session.id()).autoPager()) {
        // collect IDs for deduplication
    }
    for (var event : stream) {
        // tail live events
    }
}
```

The `for (var event : stream)` form works in Anthropic Java SDK 3.3.0 and newer.